**When a Claude Code plugin should move MCP servers to an external file**

Multiple MCP servers in one Claude Code plugin always belong in an external file, according to the plugin-dev manifest reference. The same document suggests an external `.mcp.json` for complex plugins and reserves inline definition for a simple plugin with a single server of under 20 lines. Either choice is made through the `mcpServers` field in the `plugin.json` manifest, which takes a string path to a JSON file or an inline object and defaults to `./.mcp.json`.